A custom Skill packages domain expertise and organizational knowledge for Claude as part of the Agent Skills feature. There are three ways to bring one in: create it in Claude Code, upload it through the Skills API, or add it in claude.ai settings. A company's process for writing release announcements is the kind of knowledge a custom Skill can hold.